Everything else in a furniture retailer's assembly-help assistant is built around Microsoft's AI platform, so its developer sketched a small relay server that would forward customer questions out to Claude elsewhere. She assumed that Claude couldn't be reached from where the project already lives.

The relay isn't needed for availability reasons. Microsoft Foundry is a supported platform for the Claude Messages API, the interface that offers direct model prompting access and suits custom agent loops and fine-grained control. Its status there is "Available" for all models, the very entry that also covers the Claude API, the three AWS offerings, and both forms of Claude Models on Google Cloud.

She can drop the relay from the design, name Microsoft Foundry as the platform and the Messages API as the interface, and select the Claude model on its merits for assembly questions.